Claude Fable 5 and Claude Opus 5 accept forced tool use, meaning a Claude API `tool_choice` of `{"type": "any"}` (at least one tool) or `{"type": "tool", "name": ...}` (the specified tool). Claude Fable 5.1 and Claude Opus 5.5 reject both values with a 400. Support is decided model by model, so belonging to the Fable or Opus family says nothing about it. Code with a forced `tool_choice` has to change when it moves from either of the first two models to either of the last two, for example by switching to `{"type": "auto"}`.